**Making a missing record visible before the reply goes out**

So that a business owner notices a problem ahead of sending, a warning about missing data belongs in the body of the draft, in the very sentence it affects. A bracketed note such as "[Note: No PayPal transaction found for this email — verify order ID before sending]" does this. Writing the reply as though nothing were missing and appending "Note: I couldn't find a PayPal transaction." as a footnote is the pattern to avoid. Claude receives this instruction from the ticket-deflector skill in Anthropic's small-business plugin.